**IP allowlisting and Tenant Restrictions in Claude Enterprise**

IP allowlisting and Tenant Restrictions are two network-related access controls in Claude Enterprise, and they solve different problems. IP allowlisting provides network-level access control by restricting Claude to approved IP ranges. Tenant Restrictions prevent users from accessing unauthorized Claude organizations from the company's network. The first control concerns the addresses Claude is reached from, and the second concerns which Claude organizations can be reached.